`pattern=system_rerendered` looks like an API verdict, but in `prefix_diff.py` output it is only the Python script's guess, phrased in the API's words. The script infers it from captured Claude API requests while hunting for edits that invalidate replayed `thinking` blocks on preserved-thinking models such as Claude Fable 5.2. If the API's own response header names something different, the header is the authority.

```text
kind=system_changed; pattern=system_rerendered; sections=system; changed_validated=system.0
```